**Q: Licensing timelines for families at Binti agencies: any numbers?**

Anthropic's case study on Binti, the child welfare technology company that integrated Claude into its platform, headlines a 20% reduction in family licensing timelines. In days, the timeline was cut from 110 days to under 90 days. That figure is one of two headline results in the case study. The other is that home visit report writing became 50% faster, falling from 3-4 hours to under 2 hours, as reported by social workers who use Binti's AI tools.